**Quick one: ZDR status of async tools?**

Eligible, with two qualifications. Async tools on the Messages API, which let your application report a slow tool call as running and return the result later, qualify for zero data retention (ZDR). The first qualification is that restrictions apply to Covered Models. The second involves message threads. Used without a thread, async tools add no storage of their own: the API reads a call's state only from the conversation, and your application keeps track of which calls are running. A message thread, however, isn't ZDR eligible, so the eligibility of async tools doesn't carry over to a conversation held on one. In that case the thread's own retention governs.